A training coordinator wants to see every session that one instructor recorded in Zoom during a given month, without scrolling through the instructor's whole history. The developer helping her turns to the REST API recordings reference in the Zoom plugin, part of Anthropic's knowledge-work-plugins repository on GitHub.

According to that reference, a user's Zoom cloud recordings are listed with this request, where `{userId}` stands for the instructor:

```bash
GET /users/{userId}/recordings
```

Two query parameters narrow the period. `from` sets the start date and `to` sets the end date, and both take the format YYYY-MM-DD. The developer sets `from` to the first day of the month and `to` to the last, writing each as year, month and day. Viewing recordings requires the `recording:read` scope.